For testing or troubleshooting work where Claude needs to automate a browser, Claude Code can be extended with a Model Context Protocol (MCP) server, a component that supplies Claude with additional capabilities. Among the existing servers that a developer can connect to Claude Code, the one that provides browser automation for these tasks is named playwright-mcp.